**Q: My OAuth token expires. When I save it to a Claude API vault, do I pass the lifetime in seconds, like 3600?**

A number of seconds is the wrong shape. On an `mcp_oauth` credential (an OAuth credential for an MCP server), created with the beta endpoint `POST /v1/vaults/{vault_id}/credentials`, the field is `expires_at`. It takes an RFC 3339 date-time string for the moment `access_token` expires, so convert your lifetime into an absolute timestamp first. The value must be in the future, which rules out a timestamp that has already passed. The field is optional and can also be null.

```json
{
  "auth": {
    "type": "mcp_oauth",
    "access_token": "YOUR_ACCESS_TOKEN",
    "mcp_server_url": "https://mcp.example.com",
    "expires_at": "2099-01-01T00:00:00Z"
  }
}
```